The market-researcher component, part of the Market Researcher plugin in the Claude marketplace, produces sector or thematic market research. Its output has four parts: an industry overview, a competitive landscape, a trading-comps spread of the peer set (the group of comparable companies) and a thematic ideas shortlist. The component packages these parts as a research note.